Sending email on a user's behalf is something an AI assistant can do through a connector in the Claude marketplace, provided the required permissions are in place. The same condition covers managing emails on behalf of users. The product that offers this permission-dependent ability is listed on claude.com under the title Zoho Mail, as the Zoho Mail MCP Server or Zoho Mail MCP connector.